Marcus, a security engineer at a logistics company, is puzzled. An employee signed in to Microsoft from the office without trouble while linking Claude, yet the link broke a few days later.

Connecting Claude's Microsoft 365 connector involves more than the browser sign-in. Claude's servers exchange that sign-in for access tokens, and later exchange those tokens for Microsoft 365 access on the member's behalf. In Anthropic's testing, Microsoft Entra evaluates Conditional Access policies against these server-side requests as coming from Anthropic's outbound IP addresses.

The requests identify the member and carry the device recorded when the member connected. They don't reflect the member's current device or network. A policy can therefore pass the employee's own sign-in and still block the connection a moment later, or days later. Marcus should judge his policies against those server-side requests.